Whether a call addresses a whole collection or a single item decides how a Claude Tag bundle's ID is passed in the Anthropic Python SDK's beta methods. Creating or listing credentials, domains or targets starts with the bundle's ID. Working on one existing item starts with that item's ID (`credential_id`, `domain_id` or `target_id`), and the bundle must then be named by keyword, never positionally. The keyword is `bundle_id`, shown here with an SDK `client`:

```python
bundles = client.beta.organization.claude_tag.bundles

bundles.targets.list(bundle_id)
bundles.domains.delete(domain_id, bundle_id=bundle_id)
bundles.credentials.retrieve(credential_id, bundle_id=bundle_id)
```